**Running the EFS bucket setup from an automated pipeline**

A team that applies Terraform through a pipeline should settle four points before it applies the Amazon S3 setup for Enterprise Frontier Safeguards (EFS) that the Claude Console provides.

**The pipeline role's name.** A name such as `anthropic-efs-deployer` is a mistake. The bucket policy statement `OnlyThisStacksAnthropicRoles` denies `s3:*` to roles named `anthropic-efs-*` unless they live in the bucket's AWS account and match `anthropic-efs-<role_digest>-*`, where the digest is the 20 characters that tie role names to this bucket. `NoAnthropicRoleUnderAPath` denies any `anthropic-efs-*` role that sits under a path. Keep `anthropic-efs-` out of both the name and the path.

**The region, in two places.** The AWS provider's region must equal the `region` variable, or a precondition on the bucket halts the apply with nothing changed:

```bash
AWS_REGION=us-east-1 terraform apply -var "bucket_name=<bucket name>" \
  -var "organization_id=<organization id>" -var "region=us-east-1"
```

A first apply uses the region in the Console's command, or Anthropic's recommended `us-east-1` when there is no such command. Later runs use the region applied before.

**The ids.** `terraform_data.first_external_id` creates nothing in AWS; it keeps the first apply's ids in state. If a later run passes a different `organization_id` or `user_profile_id`, the apply stops, changes nothing and prints the kept value. Do not script `-replace=terraform_data.first_external_id` as a retry: forcing new ids renames the roles, and after "Test setup" has passed that cuts off Anthropic's access.

**What a bad plan can remove.** `prevent_destroy = true` guards the ownership controls, public access block, versioning, encryption, lifecycle configuration, four inventories and bucket policy, provided their blocks remain in the file. The IAM roles and role policies lack that guard, so read every plan before applying it.